**The same pair of blocks: accepted in one place, refused in another**

A retrieved passage followed by a plain text block works as the content of a Claude Messages API user message, and image or document blocks could join them. Move that pair into a custom tool's output and the API answers with a validation error, because a `tool_result` array that includes any retrieved-passage block may hold nothing else. The block type with this placement-dependent rule is `search_result`. The accepted form:

```json
{
  "role": "user",
  "content": [
    { "type": "search_result", "source": "https://docs.company.com/overview", "title": "Product Overview", "content": [{ "type": "text", "text": "..." }] },
    { "type": "text", "text": "What does Acme Dashboard do?" }
  ]
}
```